# The token cost of a Claude Code plugin

A Claude Code plugin is not necessarily free when it sits idle. Once enabled, it can add tokens to every session, including sessions that never use it, and those tokens count against the user's usage. The shell command `claude plugin details`, followed by the name of a loaded plugin, estimates this cost and divides it into two kinds.

**Always-on cost.** These tokens come from the names of the plugin's skills, agents and commands, together with their `description` and `when_to_use` frontmatter. They are added to each session where the plugin is enabled, whether or not anything runs. Because every user carries this figure, it is the one that a plugin author should work to reduce. The report prints it on a single line:

```text
Projected token cost
  Always-on:   ~146 tok   added to every session
```

**On-invoke cost.** The body of a skill, agent or command loads only when that component runs, and the cost is paid again each time a skill or agent fires. The report's per-component table gives every skill, agent and command a row with both its always-on share and its on-invoke cost. The largest value in the always-on column identifies the component that contributes most to every session.

**Components outside the estimate.** Hooks and MCP servers receive neither a cost estimate nor a table row. Hooks are harness-only and have no model context cost. MCP tool schemas are resolved at runtime, so the command does not count them. To learn what a plugin's MCP tools add, start a Claude Code session with the plugin enabled, run `/context`, and read the `MCP tools` category.